**Q: A colleague told me the Lattice plugin for Claude is only a handful of review-writing tools. True?**

No, it is broader than that. The Lattice plugin's page on the Claude marketplace lists 20 tools, and only eight of them have reviews in their names. The other twelve refer to different areas. Five concern people and the organization, including `find-employees` and `list-departments`. Three deal with updates, for example `save-draft-update`. The last four name feedback, goals, grow competencies and one-on-ones, with one tool for each. Taken together, the names cover employees and departments, reviews, updates, feedback, goals, grow competencies and one-on-ones. Reviews form the largest group, but they account for fewer than half of the tools.